Tightening an AWS organization rule so that it also denies outsiders all KMS actions, an admin at a board-game rental service exempts Anthropic's account `804820989669` and considers the job done. The developer of the service's Claude recommendation bot points out a gap.

Two separate keys are in play. One is the default encryption key of the bucket used as customer-owned storage for Enterprise Frontier Safeguards (EFS, in beta), and it encrypts what Anthropic writes into that bucket. The other is the customer-managed encryption key in AWS KMS that is attached to the bot's Claude Platform workspace.

Anthropic calls that workspace key from a different AWS account, `915198916910`. Because the resource control policy (RCP) statement denies AWS KMS actions, the admin has to add `915198916910` as well, next to `804820989669` under `aws:PrincipalAccount`.